**Our people team is split between Google and Microsoft mail. Which mail services does the HR plugin in Anthropic's knowledge-work-plugins repository include?**

Both of yours are covered. For the email category, which plugin files refer to with the placeholder `~~email`, the `human-resources` plugin includes two MCP servers: Gmail and Microsoft 365. It names no other options for email, which makes email the only one of its seven connector categories without any listed alternatives. Microsoft 365 has a different status in the calendar category, where it appears as another option rather than as an included server.